Long answers are the whole product for a grant-proposal drafting tool, so its developer cares most about how many tokens per minute Claude may write. The workspace's entry for the model group shows just two caps, and neither concerns output. Claude Platform's Rate Limits API explains the gap: the default response of `/v1/organizations/workspaces/{workspace_id}/rate_limits` lists only limiter types that the workspace overrides.

If a group's `limits[]` contains `requests_per_minute` and `input_tokens_per_minute` but not `output_tokens_per_minute`, the workspace has no override for output tokens and inherits the organization's value. Inheritance works limiter by limiter, so one group can mix workspace and organization values. To see the output figure, the developer reads the same group from `/v1/organizations/rate_limits`, or adds `include_inherited=true` to the workspace request, which marks it with `"source": {"type": "organization"}`.